Anthropic retains a request, the earlier messages inside it and the response when an App Attest app on iOS or macOS calls a Claude model that requires 30-day data retention. Developers should disclose that in their privacy policy as well as in the App Store privacy details. The models carrying this requirement are called Covered Models, and they include Claude Opus 5.6 and Claude Fable 5.2.